Prompt caching is a Claude API feature that caches prompt content and reuses it. It can reduce costs by up to 90 percent and latency by up to 80 percent. An update on January 15, 2025 made prompt caching easier to use: after you set a cache breakpoint, the API automatically reads from the longest prefix (the opening portion of the prompt) that you previously cached.